Auditing an account, researching keywords, reviewing search terms and negatives, importing from Google Ads, getting recommendations and running reports are among the Microsoft Advertising (Bing Ads) tasks that one Markifact component is meant for. It does this work through Markifact and is included in Microsoft Ads by Markifact, a plugin in the Claude marketplace. The component is called microsoft-ads.